To keep related code together, a developer on a Java gym-scheduling app nests a `WorkoutPlan` class inside the controller that calls Claude. Claude's JSON looks right, yet it never becomes a `WorkoutPlan` object.

The missing piece is the `static` keyword. With structured outputs, Claude returns JSON that follows a schema, and the Claude Java SDK deserializes that JSON into your class using Jackson Databind (`com.fasterxml.jackson.databind`). Jackson can't instantiate non-static inner classes, so schema classes must be either top-level classes or `static` nested classes.

```java
static class WorkoutPlan {
    public List<String> exercises;
}
```

Marking the nested class `static`, as above, lets it stay inside the controller. Moving `WorkoutPlan` out to become a top-level class works too.